**Which credential creates a federation rule in the Claude API**

An Admin API key will not work when you want to add a workload identity federation rule to your organization through the Claude API. What you need is an OAuth access token with the `org:admin` scope, and there are two ways to get one: run `ant auth login --scope org:admin`, or obtain it from a workload identity federation rule. With that token in hand, send a POST request to `/v1/organizations/federation_rules`, the endpoint named Create Federation Rule. The resulting rule belongs to your organization.